Before a weekend of tinkering, a computer science student wants to know what she must have ready so that she does not get stuck halfway through setting up an AI-assisted mail client on her laptop. She has Node.js installed but has never used Bun.

For Anthropic's Email Agent Demo, a local-only sample email client powered by Claude and the Claude Code SDK, the checklist has three items:

1. A JavaScript runtime: Bun, or Node.js 18+ as the alternative.
2. An Anthropic API key, which she gets at console.anthropic.com.
3. An email account with IMAP access enabled.

Because Node.js is accepted, she can skip installing Bun as long as her Node.js version is 18 or newer. The demo is meant for local development only, so her own laptop is the right place to run it.